**So I installed Nextflow, moved it into ~/bin, and my shell still can't find it. What am I missing?**

The installation guide of the nextflow-development skill, in Anthropic's bio-research plugin, covers this under "Nextflow not found". Its remedy is to add `~/bin` to your PATH in the shell config file:

```bash
echo 'export PATH="$HOME/bin:$PATH"' >> ~/.bashrc
source ~/.bashrc
```

PATH is the list of directories the shell searches for commands. The first line appends the export statement to `~/.bashrc`, and the second loads that file into your current shell. Since the guide's quick install places the `nextflow` binary in `~/bin/`, that is the folder PATH needs to include.